**"Consent required" on four Bedrock keys**

`inferenceBedrockSsoRoleName`, `inferenceBedrockProfile`, `inferenceBedrockAwsDir` and `inferenceBedrockAwsCliPath` carry the "consent required" label in Claude Desktop on 3P (third-party inference). The label means that a value delivered by a bootstrap server applies only after the user approves it, unless machine-scoped device management set that server's address. The `trustBootstrapDelivery` key overrides that default. No approval is needed for a value set in an MDM profile, the local configuration file or the Enterprise Admin Console.